Putting the recommendation first and the supporting analysis after it is one way to lay out a hiring budget report. A reader sees the verdict and a current-versus-post-hiring metrics table at the top, then moves through numbered parts on total cost, burn rate impact, runway, return on investment (ROI) and alternative options. This is the order used by a sample report about the made-up company TechStart Inc, which Anthropic's claude-cookbooks repository keeps in its chief of staff agent folder under the name `hiring_decision.md`.